The tool loop of a thinking agent on the Claude API repeats four steps in Python: send, append the response, check `stop_reason`, return results.

```python
while True:
    response = send()
    messages.append({"role": "assistant", "content": response.content})
    if response.stop_reason != "tool_use":
        break
    results: list[ToolResultBlockParam] = [
        {
            "type": "tool_result",
            "tool_use_id": block.id,
            "content": RECORDS.get(str(block.input["id"]), "Not found"),
        }
        for block in response.content
        if block.type == "tool_use"
    ]
    messages.append({"role": "user", "content": results})
```

`send()` wraps `client.messages.create`, and `RECORDS` is a dict of records by ID. Every `tool_use` block gets a `tool_result`, all in one user message. Editing the thinking blocks causes a 400 error.